**The customer sent a project ID and nothing else about the project**

That reply is incomplete, because the Google Cloud project number is needed too. Ask for it together with a new bucket name and the region of the bucket. If the region is still open, pass along the supported Cloud Storage regions and the organization policies to check before the customer decides. The project number, project ID, name and region form the bucket details for a customer-held Google Cloud Storage bucket in Enterprise Frontier Safeguards (EFS) on Claude Platform.